**A customizable starting point for prior authorization review**

Teams that want a base to adapt to their own prior authorization use cases in Claude can begin from the Prior Auth Review skill, which is offered as a sample for exactly that kind of customization. One step comes ahead of any use: reading through its README.md file. From there, the sample can be adjusted to match the use case at hand.